**Claude.md files as team memory in Claude Code**

Claude.md files are currently the primary mechanism for team memory and knowledge sharing in Claude Code. IT teams can use them for org-wide configuration by injecting standardized Claude.md files into the `.claude` directory of every machine, and enterprise teams often do this to keep configurations consistent. More advanced team memory features are being explored, but they are not yet available.